Monday morning, once a week, is the default time at which an agent in Claude's Commercial Legal plugin brings up recently signed agreements that deviated from the team's playbook. The purpose is to have the attorney record the context of those deviations while the details are still fresh in memory. This weekly agent is called deal-debrief.